Holding a Managed Agents agent on Claude Platform to one version of a custom skill takes an explicit setting, because the default is `"latest"`. A developer can see the skill's versions with the Skills API call `GET /v1/skills/{id}/versions` and fetch a candidate with `GET /v1/skills/{id}/versions/{version}`. The chosen version number then goes into the skill's entry in the `skills` array of `agents.create()`, in the field named `version`. Here is such an entry for the TypeScript SDK, where the variable `chosenVersion` holds that number:

```ts
skills: [
  { type: "custom", skill_id: "skill_abc123", version: chosenVersion },
],
```